An operations lead at a health insurer wants to leave a session running on her desk computer, continue it from her phone during a meeting, and send a teammate a link to the result.

Her Claude Enterprise organization has the HIPAA configuration applied. This organization setting brings Claude Code and Cowork sessions on a member's own computer under the Business Associate Agreement (BAA) with Anthropic, and it makes these features unavailable:

- Claude Code Remote Control, which continues a local session from a phone or browser
- Computer access, which lets cloud sessions and cloud scheduled tasks use a linked computer's files, apps, and browser
- Dispatch, the Cowork agent that runs tasks in the background
- Session sharing links

No setting turns them on, so asking an Owner won't help. She continues the session at the computer where it runs.